The surface-access decision in a Claude Enterprise deployment settles two things: which Claude surfaces each group gets, and when each one is phased in. A surface is a place where members use Claude, such as Claude chat, Claude Cowork or Claude Code. No mechanical rule produces the answer. The admin makes a judgment call for each group, so that a surface reaches a group when the rollout strategy calls for it rather than everything being switched on at once.